**Did Anthropic start the data export? Checking Claude Enterprise audit logs**

An Owner of a Claude Enterprise organization can tell from the audit logs whether Anthropic started an organization data export. The yes/no answer is in the event info field `initiated_by_anthropic`. Next to it is a field describing the type of export, all organization data, named `export_type`. The entry for the start of the export (`org_data_export_started`) and the entry for its completion (`org_data_export_completed`) each include the two fields.